**One prompt-size table or two?**

A code review bot can call Claude directly through the Claude API or through a customer's Google Cloud project. Before each request it trims repository files to fit, and its maintainer has started a second lookup table with more cautious sizes for the Google Cloud route, just in case.

The second table isn't needed for Claude Models on Google Cloud (Anthropic managed), which is the Claude API run by Anthropic and reached through a Google Cloud project. A model's context window has the same size there as on the Claude API. The bot can key its trimming on the model alone and use one value for both routes.

The limit to look up is the one for each model, so the single table keeps a row for every Claude model that the bot supports.